An engineering manager at a logistics firm is reviewing a design in which Claude works through a long queue of delivery complaints with tools, keeping the full transcript throughout. He asks what will go wrong as the queue grows.

Anthropic's Claude Cookbook tutorial on automatic context compaction (November 24, 2025) names five problems:

1. Tokens grow linearly, because the full history is resent with each tool use.
2. Context gets polluted by results from finished tasks.
3. Costs compound, since later calls carry all earlier data.
4. Responses slow down, because massive contexts take longer to process.
5. The conversation eventually hits the 200k token context window.

Context compaction, which swaps the history for a summary at a token threshold, addresses these. His team can enable it through `compaction_control` on `client.beta.messages.tool_runner` in the Anthropic Python SDK (0.74.1 or later), or use server-side compaction, the recommended route for Opus 4.6.